**A 200 response can still mean a failed marketplace**

A script that treats HTTP 200 as success would accept broken plugin marketplaces when it uploads a `.zip` to the Claude API for checking. An archive that cannot be read as a marketplace is reported rather than refused, and the endpoint's example 200 response itself includes `"valid": false`. For `POST /v1/organizations/plugin_marketplaces/validate_archive`, known as Validate Plugin Marketplace Archive, the pass or fail answer is the `valid` field of the report. This Plugins API call is for Claude Enterprise organizations; Claude Platform (Claude Console) organizations and organizations with HIPAA readiness enabled cannot use it.